**Q: Our organization already has a commitment with Anthropic. A colleague told me we can put it toward Legora. True?**

Your colleague is right. Legora, a legal work platform powered by Claude, is available to buy through the Claude Marketplace, and an organization with an existing Anthropic commitment can apply that commitment to it. Under "How to buy Legora," the listing says: "If you have an existing Anthropic commitment, you can apply it here." For the next step, the listing tells organizations to "Contact our team to find the right path for your organization."